**`sharedInstance` and the other key interface methods**

`sharedInstance` opens the "Interface" group of key methods that the Zoom plugin's iOS reference map gives for the Zoom Contact Center iOS SDK. The rest of the group is `chatService`, `zvaService`, `videoService`, `scheduledCallbackService` and `getCampaigns`. The Zoom plugin is a partner-built Claude plugin for planning, building and debugging Zoom integrations, and it lives in Anthropic's knowledge-work-plugins repository. In the same map, two further groups of key methods cover service lifecycle and video.

```
sharedInstance
chatService
zvaService
videoService
scheduledCallbackService
getCampaigns
```